`claude auth login --sso` is the command a person re-runs in Claude Code after an admin fixes a Google Workspace SSO/SCIM email mismatch that had blocked their authentication. A Console organization uses the variant with `--console`. The person then confirms that the email matches their provisioned seat. The mismatch applies to Claude Enterprise plans and Console organizations using SCIM provisioning.

```
claude auth login --sso

# For a Console organization
claude auth login --console --sso
```